# Support reply: "My Claude trace has no tool runner span and no message text"

**The report.** "Our app calls the Messages tool runner in the Anthropic SDK. We added an OpenTelemetry destination in the Claude Console. We see `anthropic.messages.create` spans, but nothing for the tool runner, and no prompts."

**Our answer.** Two separate settings explain this.

The first is where spans (the steps of a trace) come from. Your own code emits spans such as `answer_question`. The Claude API emits server spans and everything below them. The SDK emits `anthropic.messages.tool_runner`, `anthropic.custom_tool_use` and a client span per request, and it does so only once SDK tracing is set up. Your trace has the API's share alone. After you set up SDK tracing, each request sent by the tool runner, the helper that runs your tools and passes results back to Claude, appears as an `anthropic.messages.create` CLIENT span wrapped around a SERVER span of the same name.

The second is the content mode, which controls whether spans carry model prompts and responses. The default is Metadata only (`metadata_only` in the SDK). It gives you status, timing, identifiers, token counts and text you chose yourself, such as agent and tool names and descriptions and MCP server names. Prompts and responses are excluded.

To include them, pick Full content (`content` in the SDK). The mode belongs to each destination and each SDK client individually, and you set it when adding the destination or configuring the SDK, so choosing it in one place does not change the other. If your organization has a HIPAA or FERPA data-handling restriction with Anthropic, destinations stay metadata-only in either mode.

Before switching, check your observability platform's access and retention settings against your organization's requirements, because those settings govern the content once it is stored there.